"Test setup" is the Claude Console button that checks an Amazon S3 bucket prepared for Enterprise Frontier Safeguards (EFS). For a customer-held bucket, meaning one owned by a customer of a company that offers Claude to its own customers, the company presses it and also registers the bucket. The customer does neither. The customer's part is to send the company its AWS account ID, the bucket name and the AWS region before applying the Terraform file, and to report back once the apply is done.